**Does a missing AWS region on the Bedrock client show up when I build it, or on the first call? Python `anthropic` 1.x.**

It shows up when you build it. In version 1.x of the `anthropic` Python SDK, a region is mandatory for the Bedrock clients, so `AnthropicBedrock()` and `AsyncAnthropicBedrock()` raise `ValueError` at construction if no region can be found. The error needs every source to be empty: the `aws_region=` argument, the `AWS_REGION` / `AWS_DEFAULT_REGION` environment variables, and the region configured for the boto3 session or `aws_profile`. The 0.x releases were more forgiving in the same situation. They issued a warning and fell back to `us-east-1`, which is why code with no configured region may have run without failing before the upgrade.